A benchmark score that alters nothing in your work has no use. Committing ahead of time to the change that an improved score would trigger gives it one: when the next model is released, you run your benchmark again and follow the rule you already wrote. This is the takeaway of a 3-minute Claude Academy lesson, "Decide what each score would change," number 39 in the beta course AI Fluency for Scientists.